The chat box in Claude Code's VS Code extension received two input improvements in version 2.1.280. First, a paste over 800 characters or over 2 line breaks is marked, so Claude can tell it from what the user typed. Second, invisible Unicode formatting and tag characters are removed from pasted text with a notice, and from anything else before it is sent.